**I validate Claude Managed Agents events against a strict schema listing every value I've seen. Will that bite me on the permission fields?**

It can. A client that parses tool-use events should keep working when it meets an `evaluation.type` (the policy behind the outcome) or a `reason_code` (the server's reason under `auto`) that it doesn't recognize. A schema that accepts only `always_allow`, `always_ask` and `auto`, or only `high_risk` and `indeterminate`, would reject such an event. Accept any string in those two places and add a fallback path. In Python:

```python
KNOWN = {"always_allow", "always_ask", "auto"}

policy = event.get("evaluation", {}).get("type")
if policy is not None and policy not in KNOWN:
    print("unrecognized evaluation type:", policy)  # record it and continue
```